**Q: Phase 1 of How We Claude Code: what comes out of it?**

A product spec. Phase 1 of Anthropic's How We Claude Code workshop, found in the `phase-1-exploration/` folder under `how-we-claude-code/` in anthropics/cwc-workshops, is an interview-driven brainstorm. The spec that it produces describes a bill-splitting app that needs no account and works through links. This is the step of the workshop's workflow that takes an open-ended idea and turns it into a written document. The phase ships only as a `PROMPT.MD` file, so you get the spec by running that prompt yourself. Phase 2 then uses the spec as the basis for its design directions.